**"Output that the response doesn't return": is that something I have to account for on Claude Opus 5?**

*Ran into the phrase while reading "The JSON is cut off" in the structured outputs troubleshooting guide, and now I'm unsure what applies to me.*

That note isn't about your model. Three notes in that troubleshooting entry describe only models later than Claude 5.5:

- leaving room for twice the output
- output that the response doesn't return
- stopping before the limit

Claude Opus 5 has a version number below 5.5, so none of the three describes it. They likewise don't cover Claude Mythos Preview or any other model at 5.5 or lower, such as Claude Haiku 5.5. The restriction is on those specific notes, and they become relevant if you move the request to a later model.